The internal cost sheet of the quote-build skill, part of the Claude for Manufacturing plugin in the anthropics/claude-plugins-official repository, lists machine hours with one row per operation, placed inside the sheet's delimiters. Each row has ten columns: Op, Work center / cell, Rung, Path, Cutting data basis, Setup h, Run min/pc, Other rungs, Variance drivers and Toolpath check. The sheet is for the estimator; the customer quote carries prices and none of this detail.